A startup pays for its Claude Team plan with a card issued in the co-founder's personal name. The finance contractor keeps asking for invoices that show the company's name, and the co-founder has been adding an explanatory note to each one.

The Team plan has a setting for this: a checkbox labeled "Use a different name on invoices". It lets invoices carry a name other than the one tied to the payment method.

An organization Owner sets it. The Owner opens Organization settings > Billing and checks the "Use a different name on invoices" box while adding or updating the payment method. Because the box belongs to that add-or-update step, a co-founder whose card is already on file finds it by updating the payment method.